"Our accounting system was designed for people clicking through screens. Is there one that was designed with AI in mind from the start?" A controller at a furniture wholesaler puts this question to a consultant. One candidate is Rillet, an ERP (enterprise resource planning system, the software that holds a company's financial records). According to its Claude Marketplace listing, Rillet is the agentic ERP built for what it calls Continuous Close, the close being the work of finalizing the books. The listing draws the same contrast that the controller raised: traditional ERPs are designed solely for humans, while Rillet is built from the ground up for both humans and AI agents to work together. These are the listing's own claims about Rillet's design, and the consultant should pass them on as such.